Phone scripts, printed or web-based materials, consent and assent forms and related items submitted with a trial protocol all belong in one list. Special formats, for instance Braille, an audio recording or a version in another language, get a description where they are needed. The same place should show that every required regulatory element is present in the consent form. In FDA-Clinical-Protocol-Template.md, from the clinical-trial-protocol skill in Anthropic's anthropics/healthcare repository, that place is Section 10.1.1.1.